Most-used tools float to the top of the list on every call in a video-editing copilot built on Claude Sonnet 5.5, and rarely needed ones are marked `defer_loading`. The developer asks whether either habit endangers the model's earlier reasoning.

Claude Sonnet 5.5 has preserved thinking: the Claude API checks replayed `thinking` blocks against the `system` prompt, `tools` and messages that produced them. Sorting is harmless, because tools are compared as a set keyed by name, so their order in the `tools` array is ignored.

Deferred tools have a limited exemption. A `defer_loading` tool stays out of the comparison only while nothing has named it. Once a tool result, a tool-search result or a `tool_addition` names that tool, it is compared like the others, and its definition must then stay the same. `prefix_diff.py` follows both rules when diffing captured requests.